**I was about to put our testing spend in the options table's cost column. Wrong spot?**

Yes, that column is for something else. In the options table of a measured Claude API latency search (many changes weighed on an eval), `Result: seconds, quality, cost` shows cost per task for each lever. The money for the search itself goes in an added report section, "the rules written beforehand". That section holds the decision rules, five of which are written down at the stage when the baseline is run and the plan is priced. Beside them go two figures: the budget for measuring that was approved and what was spent. It is one of two sections this report adds, the other being "combinations by configurations".